Code samples show a result and guides examine a use case, but a learner may want the subject broken into steps and taught. Anthropic covers that need too, with lessons that take a developer through building with Claude one step at a time. Those lessons make up the resource called Courses, and its address is https://academy.claude.com/courses.